**Comparing text is the wrong way to spot repeats**

A crossword-making app shows clue suggestions from a Claude Managed Agents session. After reconnects, its Go code dropped any message whose text matched an earlier one, which also hid clues that the agent repeated on purpose.

Each event carries an `ID`, and that is the key to deduplicate on. With `stream` opened by `client.Beta.Sessions.Events.StreamEvents` and `history` from `client.Beta.Sessions.Events.ListAutoPaging`:

```go
seenEventIDs := map[string]struct{}{}
for history.Next() {
    seenEventIDs[history.Current().ID] = struct{}{}
}

for stream.Next() {
    event := stream.Current()
    if _, seen := seenEventIDs[event.ID]; seen {
        continue
    }
    seenEventIDs[event.ID] = struct{}{}
    // handle the event
}
```

The map starts with the IDs of listed past events. A live event found in the map is skipped. A new one is recorded first and handled second. Open the stream before listing history, and check both iterators' `Err()` results.